**The 1,000-pattern limit in Claude Code rules**

1,000 expanded patterns and 4 MiB is the budget that all entries in one Claude Code rule's `paths` list share. Entries with no braces use none of it. An entry that would go over is kept in its unexpanded form, where the literal braces match no files. The cap exists because alternatives multiply: `{a,b}/{c,d}/*.{ts,tsx}` yields eight patterns, while `src/*.{ts,tsx}` yields two. The feature being bounded is brace expansion, the syntax that lets `"src/**/*.{ts,tsx}"` match both extensions as one of several patterns in a rule.